**Design note: how Claude Enterprise restrictions shape aliases and defaults in Claude Code**

Organization model restrictions (Claude Code v2.1.187 or later) are set in the claude.ai admin console and enforced in two places. Claude Code gets them with the account's entitlements at authentication, independently of any `availableModels` allowlist in settings, and the server applies them again when a session is created.

What a member may use comes from two levels. A model disabled for the whole organization is lost to members, although in Chat and Cowork the setting for **Auto** can override that. Custom roles grant models individually, and one granting role is enough for a member who holds several.

Indirect ways of choosing a model respect these limits.

**Aliases.** On the Anthropic API, the family alias `opus` resolves to Opus 5.6. If the organization restricts Opus 5.6 and Opus 5.5 is the newest Opus version still permitted, the alias gives Opus 5.5. With all Opus versions restricted, `/model opus` is rejected, while `opus` set through `--model`, `ANTHROPIC_MODEL` or the `model` setting leads to a session on an allowed model.

**The organization default.** This is the model Enterprise admins assign to the Default option (v2.1.196 or later, sessions authenticated with the Anthropic API). It is checked before adoption:

- With default prefix matching and `enforceAvailableModels` set, a default outside `availableModels` is remapped to a listed model, provided the member can use one.
- A default that the organization restricts, or that the account can't use, is skipped. Default can then take another role default or the organization-wide default, and otherwise resolves as if no organization default existed.